# Worked example: checking expiry and scope on Google Cloud and Microsoft Foundry

A developer maintains two deployments of Claude, one on Google Cloud (Anthropic managed) and one on Microsoft Foundry. In each, she wants to read a file's `expires_at` and `scope` using Get File Metadata, an endpoint in the beta files API reference. She sets `FILE_ID` to the ID of the file she is checking before each call.

For Google Cloud she builds a URL containing the project, the `global` location and the workspace ID, then authenticates with an access token printed by gcloud:

```bash
curl https://claude.googleapis.com/v1/projects/$ANTHROPIC_GOOGLE_CLOUD_PROJECT/locations/global/workspaces/$ANTHROPIC_GOOGLE_CLOUD_WORKSPACE_ID/invoke/v1/files/$FILE_ID \
    -H 'anthropic-version: 2026-10-21' \
    -H "Authorization: Bearer $(gcloud auth application-default print-access-token)"
```

Foundry needs a different host, an `/anthropic` path prefix and an `api-key` header:

```bash
curl https://$ANTHROPIC_FOUNDRY_RESOURCE.services.ai.azure.com/anthropic/v1/files/$FILE_ID \
    -H 'anthropic-version: 2026-10-21' \
    -H "api-key: $ANTHROPIC_FOUNDRY_API_KEY"
```

She writes her parsing against the endpoint's example response, where the relevant fields are these:

```json
{
  "created_at": "2025-04-15T18:37:24.100435Z",
  "expires_at": "2025-05-15T18:37:24.100435Z",
  "scope": {
    "id": "id",
    "type": "session"
  }
}
```

Both `created_at` and `expires_at` are timestamps in the same format, so one parsing routine covers them. Because `scope` is an object rather than a string, she reads `scope.id` and `scope.type` separately, and the latter is `"session"` in the example.

Her two platforms are half of the four that have request examples. Should she add the others, the Claude API at `api.anthropic.com` takes a Bearer API key, and Claude Platform on AWS uses SigV4 request signing.